**Telling a single-source read from a merged read in a Claude Code mod**

Some settings requests target one source and others want the merged result. A mod's `settings.read` hook, its handler for settings reads, separates the two by testing `e.source`. When a mod requested one source, as with `$.settings.read({ source: 'policy' })`, that string is set and only the matching layer is left in `e.layers`, a field that needs Claude Code v2.1.304 or newer. Reads of the merged settings, by Claude Code or by a mod, leave it out.

```javascript
on('settings.read', async ($, e, next) => {
  if (e.source) $.ui.log('One source requested: ' + e.source)
  return next(e)
})
```